The Holiday 2026 usage promotion for Claude treats Fable differently depending on plan and seat type. On Max, on Ultra, and on premium seats in Team and seat-based Enterprise plans, Fable use counts half, like other usage during the offer. On Pro and on standard seats, Fable still runs on usage credits, and the promotion doesn't cover usage credits.